**Reading past the first page of installation settings**

By default, a Claude Enterprise organization listing a Plugin's installation settings through the Claude API receives 20 items per page in the `data` array. Any page size from 1 to 100 can be requested with `limit`. To continue, the caller copies the response's `next_page` token, a field that is either a string or null, into the `page` query parameter (at most 2048 long) of the following List Plugin Installation Settings request.

```bash
curl "https://api.anthropic.com/v1/organizations/plugins/$PLUGIN_ID/installation_settings?limit=100&page=page_MjAyNi0wOS0xNlQxNDowNTowOVo" \
    -H 'anthropic-version: 2026-10-21' \
    -H "Authorization: Bearer $ANTHROPIC_API_KEY"
```